Run it after a confirmation, or never touch it: these are two outcomes a PHP application must be ready for when a Claude Managed Agents session requests one of its custom tools. The request arrives as an `agent.custom_tool_use` event. Some requests need confirming first, and executing the tool ahead of that confirmation is wrong. Other requests are refused outright, and for those even a reply is off limits, so no result goes back. The event says which case applies in its `evaluated_permission` field, where `ask` marks the confirm-first case and `deny` marks the refused one.